**Q: Knowledge-wiki quickstart in anthropics/claude-quickstarts: which file do I run?**

Run the notebook `distill_documents_into_knowledge_wiki.ipynb`. It is the runnable artifact of the knowledge-wiki quickstart, found in `managed-agents/knowledge-wiki`, and it both builds the wiki and queries it. Two other items support it directly: the `prompts/` directory, which holds the agents' prompts, and `utilities.py`, which holds the notebook's functions. Everything else in the directory exists to set that notebook up. The README suggests running it top to bottom once on the worked example, M&A due diligence, and then pointing it at your own corpus.